**The nine values of `organization_role`**

List organization users in the Claude Compliance API sets `organization_role` to one of nine values: `admin`, `billing`, `claude_code_user`, `developer`, `managed`, `membership_admin`, `owner`, `primary_owner`, or `user`. The value is the person's built-in membership level within the listed organization. Custom role-based access control (RBAC) role assignments, returned by List roles, form a separate and independent axis.